A nonprofit's volunteer developer inherits an agent that has been edited several times. She wants to see its history, and once its replacement is running she wants to retire it.

Claude Managed Agents handles both with endpoints under the agent's own path. Agents are versioned, starting at version 1, and each update creates a new version. The API reference in Anthropic's launch-your-agent skill lists these two calls, where `$BASE` is `https://api.anthropic.com/v1` and `$AGENT_ID` is the id returned at creation:

```
GET  $BASE/agents/$AGENT_ID/versions
POST $BASE/agents/$AGENT_ID/archive
```

The `GET` request to `/versions` lists the agent's versions, which answers her question about its history. The `POST` request to `/archive` archives the agent when she is done with it.